**Q: A broker told me their firm used to be on Anthropic's list of unauthorized sellers but got taken off, so their vehicle is now approved. That checks out, doesn't it?**

That conclusion is mistaken. Anthropic does periodically update its published list of firms not authorized to buy or sell its shares, based on current information. Taking a firm off the list, however, does not mean Anthropic recognizes or approves any investment vehicle connected to it. Anthropic still does not recognize transfers that its Board of Directors has not approved, nor interests held through special purpose vehicles (SPVs). For that reason, investors should continue to independently validate any purported Anthropic investment, whatever the list currently shows. A seller who cannot document board approval for the transfer deserves particular caution.